The Claude for Government configuration becomes the only authority for an app's telemetry settings once a member has signed in and the app has loaded it. From that point, telemetry settings made on the device itself are ignored. Problems at the agency's telemetry collector do not interrupt work in Claude Desktop: if the collector refuses requests or cannot be reached, the app keeps running and members see no error.